Priya sits on the risk committee of a manufacturing company. Before the next meeting she wants to know how a practicing security leader weighs what an autonomous AI system can do against what could go wrong.

Jason Clinton, Deputy CISO (chief information security officer) at Anthropic, addresses this in the on-demand Anthropic webinar "Secure the Advantage: A CISO's Guide to Agentic AI." Anthropic says a capability-versus-risk tradeoff sits at the center of every decision to approve an agentic AI use case, and Clinton breaks down how he evaluates it. His discussion covers three questions: which agentic capabilities are ready for enterprise deployment, which ones aren't, and what controls actually matter when the system being governed can take actions on its own.